**Can I assume Claude Fable 5 will verify as it goes on a days-long task, or must I spell it out? If so, what goes in the instruction?**

Spell it out. Long-run prompts for Claude Fable 5 should make self-verification explicit and name three things: how often to check, who checks (subagents), and what the work is measured against (the specification). This wording covers all three:

```text
Establish a method for checking your own work at an interval of [X] as you build. Run this every [X interval], verifying your work with subagents against the specification.
```

Replace `[X]` and `[X interval]` with the cadence that fits your task. The instruction names subagents because separate, fresh-context verifiers tend to outperform the model critiquing its own work.